The feedback setting in Claude Console, which an Admin of the account manages, covers one kind of user feedback: the thumbs up / thumbs down feedback that members of the Console organization submit. Anthropic is the recipient of that feedback. Changing the setting therefore changes whether organization members are able to send these thumbs up or thumbs down signals to Anthropic.